**A tool in my Java agent keeps failing, and nothing about it shows up in our logs. Am I missing a setting in the Anthropic SDK?**

No setting covers that in Java. Python is the only SDK whose tool runner (beta) logs a failed tool. Whenever a tool raises an unhandled exception, the Python SDK writes the full exception, stack trace included, through the standard `logging` module. Outside Python, no SDK logs the failure.

To see why your Java tool failed, catch the exception inside the tool function and log it there, before you return a result or rethrow. The same advice applies in TypeScript, Go, Ruby, C#, and PHP. The tool result sent to Claude is no substitute, since it has `is_error: true` and the exception's message but no stack trace.